**The `system` parameter and its Text Completions counterpart**

The `system` parameter of a Messages API request carries the system prompt for Claude. The Text Completions API handles it differently: there the system prompt is part of the prompt text itself and goes before the first `\n\nHuman:` turn. This distinction is stated in a reference answer from the evaluation set of the July 2024 Claude Cookbook guide "Retrieval augmented generation".